A radiology group operating under HIPAA wants a review checklist for the function definitions that its Claude-based report router sends. Reviewers currently glance at the field names and approve.

The router uses strict tool use (`strict: true` on a tool in the Messages API). This feature is HIPAA eligible, but protected health information (PHI) must stay out of tool schemas, because compiled schemas are cached apart from messages and lack the same PHI protections. The checklist should cover at least four places in `input_schema`:

1. Property names
2. `enum` values
3. `const` values
4. `pattern` regular expressions

A generic choice list holds no patient details:

```python
"modality": {"type": "string", "enum": ["xray", "ct", "mri"]}
```

An `enum` of patient names fails review, as does a `const` or `pattern` that embeds a patient's record number. Those details belong in prompts and responses.